**I've been treating a 422 from Glean as a problem with my query and a 401 or 403 as a problem with my credential. Have I got that split right?**

Yes, that matches the Glean API reference in the enterprise-search skill from Anthropic's claude-tag-plugins repository. A `401` or `403` means the credential is not configured or lacks access. The credential is the token sent in the `Authorization: Bearer ${GLEAN_API_TOKEN}` header. A `422` means the query is invalid, and the reference names two causes: operators that cannot be parsed and an unknown enum value. The fixes differ accordingly. After a `401` or `403`, look at the credential and its access, and after a `422`, correct the query.